`I[Feature]Event` (or `I[Feature]CtrlEvent`) and `I[Feature]Controller` are the two interfaces to identify inside a Zoom Windows Meeting SDK feature header. The event interface holds the callbacks, and the controller interface holds the actions and queries. A listener class inherits from the event interface and has to implement all of its pure virtual methods. The Zoom plugin's guide in anthropics/knowledge-work-plugins also advises adding logging so that it is visible when events fire.

```cpp
class MyAudioListener : public IMeetingAudioCtrlEvent {
    void onUserAudioStatusChange(IList<IUserAudioStatus*>* lstAudioStatusChange) override {
        // React to audio events
    }
    // ... implement all pure virtual methods
};
```